An explicit credential, meaning one passed in code, is the only Claude API credential that the Anthropic C# v13, Go v2 and Java v3 SDKs use. None is read from environment variables or from a profile on disk. In Java this holds whether `fromEnv()` comes before or after the credential is set. Older releases differed: in Go v1, `ANTHROPIC_API_KEY` and `ANTHROPIC_AUTH_TOKEN` won over config, profile and federation options, and in Java v2 a key or token found by `fromEnv()` could be sent as well or instead.

```java
// v3 uses apiKey only
AnthropicClient client = AnthropicOkHttpClient.builder()
    .fromEnv()
    .apiKey(apiKey)
    .build();
```